Working safely in Claude Cowork rests on review and validation. The person reviews the plans that Claude makes and the outputs that it produces. A skill, which a person builds for a recurring process, should be validated with evals before it is relied on. These habits apply because Cowork acts on the person's behalf in their files, folders, and apps.